**Two ID systems behind `slack_channel_id` and `slack_workspace_id`**

`slack_channel_id` and `slack_workspace_id` are names that the Claude Tag API, a beta for Claude Enterprise organizations that manages Claude Tag in Slack, uses for two separate kinds of value. As query parameters they accept the ID that Slack itself assigned. Inside a request body, and in every response, they hold the `id` that the Claude Tag API issued for that channel or workspace. Bodies and responses can still carry Slack's own IDs, but those always sit under `slack`, as `slack.channel_id` and `slack.workspace_id`.